Some organizations bill their Claude spend back to cost centers or to client-matter numbers, which means labeling claude.ai projects with those codes. Their IT staff and administrators can have internal systems do that labeling automatically instead of a person doing it manually. The tool Anthropic offers for this is the Admin API for project tags, a beta feature announced Dec 10, 2026 and open to eligible Claude Enterprise organizations.